What's New in Claude Fable 5.2 documents capabilities, API changes and availability for two models, Claude Fable 5.2 and Claude Mythos 5.2. It is at `https://platform.claude.com/docs/en/models/fable-5-2/whats-new-fable-5-2.md`. A separate Claude Platform docs page, Introducing Claude Fable 5, describes capabilities, API changes and availability stages for Claude Fable 5 and Claude Mythos 5, at `https://platform.claude.com/docs/en/about-claude/models/introducing-claude-fable-5.md`.